**Four assumptions about Claude models and effort that coding results contradict**

The evidence here is Anthropic's internal agentic-coding benchmark: 370 repository tasks, graded by the tests in each repository, with costs in USD per attempt. Effort is the per-request level, such as `medium` or `high`, that trades cost for intelligence.

**"Default effort is one level across models."** It varies. Claude Opus 5.5 defaults to `medium`. Claude Sonnet 5.5 and Claude Fable 5.1 default to `high`, and so does Claude Fable 5.2 on the Messages API. A comparison "at defaults" can put one model at `medium` beside another at `high`.

**"A model at `high` outscores a model at `medium`."** The released Claude Fable 5.1, alone at `high`, solved 317 tasks, or 85.7%, on October 7, 2026. Claude Opus 5.5 alone at `medium` solved 86.6% of its attempts. The Fable 5.1 figure comes from one attempt per task and the Opus 5.5 figure from five, so the gap of under a point deserves caution.

**"The same effort label means a similar bill."** With both at `medium`, Claude Opus 5.5 cost less than two thirds of what Claude Fable 5.2 cost per attempt. The Fable 5.2 side is a single run in which 369 of 370 tasks were scored, after a setup-check failure.

**"`medium` is a safe setting everywhere."** It is Claude Opus 5.5's default, but for Claude Sonnet 5.5 it is a step down. On September 24, 2026, with one attempt per task, Sonnet 5.5 scored 77.8% at `high` for $0.33 and 62.7% at `medium` for $0.16. That is about 48% of the cost and about 15 points lost.